**Claude for Sheets compared with chained prompts (2024)**

Claude for Sheets had two advantages over chained prompts, according to an evaluation answer in the Claude Cookbook guide "Retrieval augmented generation", published July 2, 2024 and based on the Claude documentation of that time. First, it could test prompts in parallel across evaluation suites, which was more efficient than chained prompts running in sequence. Second, it was better suited to office tasks such as survey analysis and data processing.